**How does someone find out whether Enrichley has their details, and get them removed?**

Enrichley, the B2B lead plugin listed on the Claude marketplace, offers two routes: visit https://enrichley.com/data-removal or email privacy@enrichley.com. Either can be used to ask whether Enrichley holds your data, to request deletion, or to opt out. As for its legal basis, Enrichley states that where it acts as controller, processing relies on legitimate interests under GDPR Art. 6(1)(f). That statement is limited to cases in which Enrichley is the controller. It also says that CCPA/CPRA sale or sharing opt-outs are available. Its privacy policy at https://enrichley.com/privacy-policy has the details.